**Q: Our Members page in Claude still lists "Chat" and "Chat + Claude Code." Do we keep those forever, or will this change at some point?**

Seeing those two seat types in Organization settings > Members usually means yours is an existing usage-based Claude Enterprise organization provisioned before the move to a single seat type. Your plan will transition to the single Enterprise seat model at your next contract renewal. That seat includes Claude Code access for every member.

One group doesn't make this move: HIPAA-ready Enterprise organizations are provisioned with separate Chat and Chat + Claude Code seats and are not eligible for the single seat. Your Anthropic Contact or the Sales team can answer questions about an upcoming renewal.